**What counts as a pass for a trigger eval query on an Agent Skill?**

Each eval query is a sample user prompt with a `should_trigger` label, and it passes when the agent's behavior matches that label. There are two passing cases:

* `should_trigger` is `true` and the skill was invoked.
* `should_trigger` is `false` and the skill was not invoked.

For example, with a CSV analysis skill:

```json
[
  { "query": "whats the quickest way to convert this json file to yaml", "should_trigger": false }
]
```

This query passes when the agent handles the request without invoking the skill. If the agent loads the skill for it, the query fails. A query labeled `true` fails the opposite way, when the skill is never invoked.